**Reviewing a PR: it points Claude's memory tool at one shared folder for all logged-in accounts. The author says the sample code handles isolation. True?**

No, and the PR needs changes before it merges. The reference implementations of the Claude API memory tool come without built-in access control, so nothing in them separates one account's files from another's.

The memory tool is client-side. Claude issues commands such as `view`, `create` and `delete` against files in a `/memories` directory, and your tool handlers, the code that carries out those commands, control the storage. For a multi-user system, ask the author to add two things to those handlers: a separate memory directory for each user, and authentication.